**What one entry of `GET /v1/organizations/rate_limits` represents**

An entry in the response of the Claude API's `GET /v1/organizations/rate_limits` stands for exactly one rate-limit group and carries the set of limiter values that apply to that group. Groups come in two kinds. One kind is a model family. The other is an API-surface category, of which the Message Batches API and the web search tool are two examples.